**Copying text into a Claude chat changes how it may be used**

Suppose a Claude Pro user who allows model improvement copies a paragraph from a Google Drive document straight into a conversation. That paragraph may then be included in the data Anthropic uses to improve its models. Content that was never copied in stays outside that data, because Anthropic's consumer policy for Free, Pro, Max and Claude Code on those plans excludes raw content from connectors, a category that takes in Google Drive as well as local and remote MCP servers.